A developer at an online furniture shop needs descriptions for 40,000 products. Nobody is waiting on the text, and she plans to use a small Claude model for simple items and a larger one for premium lines. She worries that only some models can take work in bulk.

The Message Batches API fits this job. It accepts many Messages API requests together, processes them asynchronously, and costs 50 percent less than standard prices. Batch processing is available on every Claude model, so she can pick Claude Haiku 5.5 (`claude-haiku-5-5`) for the simple items and Claude Opus 5.5 (`claude-opus-5-5`) for the premium ones without losing batch access.

Each request carries a unique `custom_id` and a `params` object that names the `model`. Her 40,000 requests are under the cap of 100,000 per batch, provided the batch also stays within 256 MB.